When one product (a single SKU) is refunded three times, the cause to look at is the product itself rather than three separately dissatisfied buyers. When orders go out partially or in split shipments, customers get in touch a week or two afterwards asking "where is the rest of my order." Both readings of Shopify order data belong to the churn guidance in the review-reputation skill, which Anthropic ships in its Small Business plugin.